A graduate student building a lecture-capture tool on Zoom sees two opening exchanges in his traces, one numbered 1 and 2 and another numbered 3 and 4. He wonders whether his code is greeting the server twice by mistake.

They are two different handshakes. The RTMS data-types reference in the partner-built Zoom plugin for Claude lists both under RTMS_MESSAGE_TYPE, the enum that numbers Zoom RTMS messages. For signaling, the client sends 1 SIGNALING_HAND_SHAKE_REQ and the server replies with 2 SIGNALING_HAND_SHAKE_RESP. For media, the client sends 3 DATA_HAND_SHAKE_REQ and the server replies with 4 DATA_HAND_SHAKE_RESP. In both pairs the request goes from client to server and the response comes back from server to client. If he meets the value 0, that is UNDEFINED, the default, and the table gives it no direction.